A partner opening a tabular-review workbook six months after it was made should be able to see exactly what was asked, according to Anthropic's Excel Output Spec for the corporate-legal plugin. The file meets that need by carrying each column's id, label, type, options and prompt, copied row by row from `.review-schema.yaml`. Those definitions sit on a dedicated sheet called `_schema`.